Reading comes before questions when a developer gives no instructions about a slow Claude API application. The calling code and timing logs are examined first, and the result is a description of two or three suitable changes with the risk of each, while the files stay as they were. Paid timing runs wait for a yes, and the expected cost is given up front. A project containing no Claude API calls prompts a question about which code was intended. All of this is triggered by the bare command:

```
/claude-api latency-optimize
```